While planning a Go pipeline that tags incoming photos for a birdwatching community, an engineer is asked by her lead, "Is pasting in a secret string the only way this thing can sign in to Claude?"

An API key is one choice among several. The authentication options for reaching the Claude API with the Anthropic Go SDK include Workload Identity Federation, so the lead can put it on the list of candidates for the pipeline.

The API key route remains available for a first prototype. By default the SDK reads the key from the `ANTHROPIC_API_KEY` environment variable:

```go
client := anthropic.NewClient()
```

A key can also be supplied in code through `option.WithAPIKey`. If that key is a personal or service account key scoped to the organization, the workspace ID goes in the `anthropic-workspace-id` request header.